**Q: Am I right that the reg-feed-watcher catalog points to the OECD for following AI rules outside the EU and the US?**

You are. Under its international listings, the Regulatory Source Catalog for the reg-feed-watcher skill in Anthropic's claude-for-legal regulatory-legal plugin calls the OECD AI Policy Observatory (`https://oecd.ai/en/`) best for tracking non-EU, non-US AI rulemaking. It is available as HTML plus a newsletter and covers national AI policies and OECD guidance. Two other entries appear alongside it. The Council of Europe news page offers RSS and HTML and covers CoE treaties, including the AI Framework Convention. A UK Parliament Bills RSS feed at `https://bills.parliament.uk/rss/publicbills.rss` covers UK bills and is marked "verify". The catalog's URLs were verified as of May 2026.